The maintainer of a code-review bot on Claude Sonnet 5.5 is asked by his manager whether moving to the newer Sonnet will raise the per-token rate or shrink how much code fits in one request.

Neither figure changes. Claude Sonnet 5.6 and Claude Sonnet 5.5 both cost $2 per million input tokens and $10 per million output tokens, and both offer a 1M-token context window with 128K maximum output. The differences lie elsewhere:

| | Claude Sonnet 5.6 | Claude Sonnet 5.5 |
|---|---|---|
| Thinking | Adaptive (always on) | Adaptive |
| Default effort | `medium` | `high` |
| Knowledge cutoff | Oct 2026 | Jun 2026 |

Adaptive thinking means the model decides how much to think, steered by the effort parameter. A bot that never sets effort on the Claude API runs at `high` on Claude Sonnet 5.5 and at `medium` on Claude Sonnet 5.6, so he should choose that level deliberately when migrating.